Tomasz maintains a lookup table that turns API failures into short messages for his support team at a publishing house. One row is unfinished: he knows the name `unsupported_charset` from the upload check for zipped plugin collections, but not which status number goes beside it.

The number is 400. Validate Plugin Marketplace Archive, the Plugins API endpoint at `POST /v1/organizations/plugin_marketplaces/validate_archive`, returns `unsupported_charset` with HTTP status 400, and the code appears in the response body at `error.details.error_code`.

His table should match on the code and not on 400 alone, because this endpoint also answers 400 for a part sent without a filename, a second archive part, or any other form field. The Plugins API is open to Claude Enterprise organizations only, not to Claude Platform (Claude Console) organizations or organizations with HIPAA readiness enabled.